To compare languages fairly, a ticket-resale startup is writing one tiny event-description generator four times. Esra's job is to confirm that every version asks the same AI model with the same length cap, though the lines look different.

The Claude API quickstart's examples for the Anthropic SDKs all name one model, spelled to suit each language. Python and TypeScript pass it as a quoted string, while C# and Go use an identifier from the SDK.

| SDK language | Model | Max tokens |
|---|---|---|
| Python | `model="claude-opus-5-6"` | `max_tokens=1000` |
| TypeScript | `model: "claude-opus-5-6"` | `max_tokens: 1000` |
| C# | `Model = Model.ClaudeOpus5_6` | `MaxTokens = 1000` |
| Go | `Model: anthropic.ModelClaudeOpus5_6` | `MaxTokens: 1000` |

The string form uses hyphens throughout, and the C# and Go identifiers end in `5_6` with an underscore. The max-tokens value is 1000 in all four, so Esra checks each file against its row.